A lab manager at a research institute wants to know how much her scientists use Claude's science product, and she would like the figures per person and per day.

Two parts of the Claude API's beta Analytics API apply. In `BetaAnalyticsProductFilter`, the list of product surfaces, the value `science` is Claude Science. The object `BetaAnalyticsScienceMetrics` holds Claude Science activity metrics for a single user on a given day, which matches the per-person daily view she wants.

The `science` value may not capture everything. Use of the Claude Science plugin in chat and Cowork can be reported under `chat`, `cowork` or `chat_cowork_unified` instead; the last of these is Chat and Cowork unified, Cowork's features inside claude.ai chat. If her scientists use the plugin there, some of that use can appear under those values rather than `science`.